**Keeping a Zoom RTMS transcript in English**

To hold a Zoom RTMS transcript to one language with no automatic switching, a client passes `enable_lid: false` alongside a source language. English is number 9 in `src_language`, and text output is number 5 (TEXT) in `content_type`. Together these three fields form the transcript parameters described in the partner-built Zoom plugin's manual WebSocket example (anthropics/knowledge-work-plugins). There they are sent inside `media_params` in the media WebSocket handshake:

```javascript
media_params: {
  transcript: {
    content_type: 5,            // TEXT
    src_language: 9,            // English
    enable_lid: false
  }
}
```